**Q: What inputs does the hill-climb report builder actually consume? I'm trying to work out how much glue code to budget for.**

Budget none, as long as your rounds use the standard layout. In the claude-api skill's `/claude-api hillclimb` loop, each round already records its outputs in the flow directory, `.claude/hillclimb/<flow>/`, and the report builder reads those same files:

- `summary.json`
- `results.jsonl`
- `traces/`
- `change.*`

Nothing further has to be produced for the report. Once the round's runner has exited, run `build-report.mjs` (or `build-report-lite.mjs` when the full viewer isn't on disk) with `node` or `bun`. Glue code comes up only when a run directory has a different shape, which the full viewer handles through a small adapter.